**1-2 per category, or 3-5 for a single type**

A general request for Claude Code automation ideas should yield one or two picks in each category, chosen as the most valuable, so that the user is not overwhelmed. A narrower request changes the count: if a user asks only about hooks, for example, the answer should cover hooks alone and offer 3-5 options. Both numbers come from the instructions in `claude-automation-recommender`, the skill in the claude-code-setup plugin of anthropics/claude-plugins-official.